# Exercise: predict what a sensitivity label list blocks

An administrator configures Claude Desktop's local Microsoft 365 connector, on an up-to-date device, to block one Microsoft Purview sensitivity label. The list takes GUIDs and not names, so the administrator ran this in Security & Compliance PowerShell and copied the GUID of a parent label called Projects:

```powershell
Get-Label | Format-Table DisplayName, Name, Guid
```

Projects has a sublabel, Drafts, whose GUID wasn't added. The connector checks each item's label before giving it to Claude or changing it. Decide whether each request below is blocked.

1. **An MP4 in SharePoint labeled Projects.** Blocked. Word, Excel, PowerPoint, PDF, and MP4 files in SharePoint and OneDrive are checked, with the type taken from the extension.
2. **A Word file labeled Drafts.** Not blocked. A parent's GUID doesn't extend to sublabels, so Drafts needs its own place on the list.
3. **An Outlook draft labeled Projects, with an attachment.** Both are blocked. Drafts of email count as email, and attachments share a blocked message's fate.
4. **An unlabeled email with a PDF attachment labeled Projects.** The attachment is blocked on account of its own label.
5. **The same email with an `.xls` attachment.** The attachment isn't checked for a label of its own; that holds for `.doc` and `.ppt` as well.
6. **An unlabeled OneNote item.** Blocked. With any list in place, all OneNote, Loop, and Whiteboard items are off limits.
7. **A password-encrypted file of a checked type.** Blocked, because the connector can't read its label.
8. **A whole-mailbox search.** It runs, but the results carry no text excerpts. File search results lose their excerpts too.